**The Commercial Counsel Plugin: Scope, Users and Limits**

Anthropic's claude-for-legal repository on GitHub includes the Commercial Counsel plugin, named `commercial-legal`, for in-house commercial contracts work. It covers six workflows: vendor agreement review, NDA triage, SaaS subscription review, renewal tracking, escalation routing and business-stakeholder summaries. The plugin is organized around a team practice profile, which a first-run conversation called the cold-start interview writes. Through that profile, the plugin learns the team's own playbook of contract positions instead of applying a generic one.

Four roles are named as users. Commercial counsel rely on it mainly for vendor agreement review, escalation routing and stakeholder summaries. Contracts managers and paralegals use it for NDA triage, renewal tracking and first-pass review. Procurement staff use it for renewal awareness and receive stakeholder summaries. Sales and business development (BD) staff can triage an NDA themselves before pinging legal.

Whoever runs it, the status of the result is the same. The plugin's README states: "Every output is a draft for attorney review — cited, flagged, and gated — not a legal conclusion." The labor is divided accordingly. The plugin reads the documents, applies the playbook, finds the issues and drafts the memo, and a lawyer reviews, verifies and decides.

The README describes three guardrails that support this arrangement. Citations carry a tag showing their source, so a reader can tell which ones came from a research tool and which ones need checking. Privilege markers are applied conservatively so that nothing waives by accident. Consequential actions, namely filing, sending and executing, are gated behind explicit confirmation.